**A script in the sandbox tries to call an outside web service**

Imagine Claude writes a Python script that requests exchange rates from a public URL and runs it in its sandbox. The request cannot go out, because no outbound connections are permitted and the internet is switched off for security. The script also has no path to the host machine, to another container, or to files beyond the workspace directory. These restrictions are the networking and isolation rules of the Claude API code execution tool's container.